While changing how long the containers behind a cinema chain's showtimes connector wait on shutdown, a developer edits two config files and wonders whether anything else must stay in step. In a Claude Enterprise MCP tunnel on Docker Compose, each service's `stop_grace_period` is set longer than a timeout in that service's config.

| Service | `stop_grace_period` | Longer than |
| --- | --- | --- |
| `mcp-proxy` | `35s` | `shutdown_timeout` (`30s` in `mcp-proxy.yaml`) |
| `tunnel-client` | `70s` | `drain_timeout` (`60s` in `tunnel-client.yaml`) |

After his edits, he confirms that both grace periods still exceed their timeouts.

The order of stopping is already handled by an entry on `tunnel-client`:

```yaml
depends_on:
  mcp-proxy: {condition: service_started, restart: true}
```

With it, Compose stops the client before the proxy and restarts the client along with the proxy.